**Does "Not approved" on a Linked billing app always mean the whole app was rejected?**

No. The label can refer to the app or to a change to it. The Claude Console's OAuth apps page (https://platform.claude.com/customers/oauth-apps) shows a status for each app that uses Linked billing, which is in beta, and both review statuses have that double scope:

- **Not approved**: Anthropic finished reviewing the app or the change and didn't approve it.
- **In review**: Anthropic is still reviewing the app or a change to it.

If you see **Not approved** after submitting a change, it can be about that change. The two other statuses are simpler. **Testing** means you haven't published the app, and **Active** means it's live, so any eligible customer can link to it.